**Q: Done testing. How do I get rid of an MCP server in Claude Code?**

Use `claude mcp remove <name>` with the name you gave the Model Context Protocol (MCP) server when you added it. For one called `claude-code-docs`:

```bash
claude mcp remove claude-code-docs
```

Claude Code confirms with a message like this:

```text
Removed MCP server "claude-code-docs" from local config
```

It also prints a `File modified:` line that shows which file it updated. Removal is optional, but it's worthwhile for servers you've stopped using, because each connected server's tool names and instructions load into every session and take some space in Claude's context window.